The Service CIDR of a Kubernetes cluster can trip IP validation in an MCP tunnel on Claude Platform (research preview). Some managed distributions allocate it outside RFC1918, while the tunnel proxy dials only RFC1918 private addresses by default. To check your cluster, run:

```bash
kubectl get svc kubernetes -n default -o jsonpath='{.spec.clusterIP}'
```

When the returned address isn't within `10.0.0.0/8`, `172.16.0.0/12`, or `192.168.0.0/16`, look up the cluster's Service CIDR and add it to `upstream.allowed_ips` in the proxy config.